**Read every Bundle's domain entries over the Claude Tag API. Nothing blocks my host. Still `credential_host_restricted`. What now?**

Check claude.ai next. The Claude Tag API, which is in beta and limited to Claude Enterprise organizations, leaves Bundles that Claude Tag manages out of its list. A complete pass over the API's results can therefore miss the domain entry, or "network rule" in the error message, that blocks your credential's host or token endpoint.

Look through claude.ai for an entry that matches the host. When it doesn't turn up there, ask your Anthropic account team. If the credential can do without that host, removing it from the request is the other way to resolve this `400` error.